A log-analysis daemon written in Rust must decide, for each rejected Claude request, whether to pause, slow down, flag a bad request, or try later. Its author has been parsing message text.

In the Claude API Rust SDK, `CallError::Api(error)` matches every error response, and match guards narrow it to one error code, one status, every 4xx, or every 5xx.

```rust
match err {
    CallError::Api(error) if error.error_code()
        == Some(&ErrorCode::EnforcedSpendLimitReached) => { /* one code */ }
    CallError::Api(error) if error.kind()
        == ApiErrorKind::RateLimit => { /* 429 */ }
    CallError::Api(error) if error.is_client_error() => { /* every 4xx */ }
    CallError::Api(error) if error.is_server_error() => { /* every 5xx */ }
    _ => {}
}
```

The arms run from narrow to broad because the first match wins. The 5xx guard covers statuses such as 500, 504, and 529. For a status that has no `ApiErrorKind` variant, compare `error.status()`.